If a study device fails to operate as intended, the sponsor and the manufacturer both hear about it immediately, and the device may have to be sent back for analysis. Malfunction is one of six device categories needing special monitoring; the others are migration or displacement, fracture or breakage, related infections (including surgical site infections), removal or revision, and device-related thrombosis or embolism. A 24-hour deadline for informing the sponsor covers all of them. The clinical-trial-protocol skill in Anthropic's anthropics/healthcare repository terms these events of special interest.